**A workspace policy can block External Storage deletion**

Being listed as allowed storage in an Enterprise Frontier Safeguards workspace policy keeps an External Storage from being deleted through the Claude API. The block applies even to storage that would otherwise be erased at once, such as available storage, and it lasts while the listing remains. A request to the beta Delete External Storage endpoint for such storage fails with HTTP 400 and the code `external_storage_in_workspace_policy`.